A developer who wants a support chatbot that finds a customer's name, email and phone number, reports on an order, or cancels an order on the customer's behalf can start from a worked Python example. In that example, Claude (`claude-opus-5-5`, called through the Claude API with the `anthropic` SDK) picks a tool for each request, and the application's own functions execute it. Tools run this way are called client-side tools. The example is the Claude Cookbook recipe "Creating a customer service agent with client-side tools", dated April 3, 2024, and its customer and order records are synthetic.